A script that treats HTTP 200 as a pass will misjudge broken plugin marketplaces. Validate Plugin Marketplace Archive, the Plugins API call that tests an uploaded `.zip` for synchronization into claude.ai, sends a 200 report even when the marketplace fails, including when the archive is unreadable as a marketplace. The failure shows in the body as `"valid": false`, so the field to test is `valid`. Claude Enterprise organizations can make this call; Claude Platform (Claude Console) organizations and organizations with HIPAA readiness enabled cannot.